Microsoft Docs is a plugin listed in the Claude plugin marketplace. Once installed, it connects Claude directly to official Microsoft documentation hosted on learn.microsoft.com. Through that connection Claude can reach documentation, API references and code samples. The listing names Azure, .NET, Windows, Microsoft 365 and Power Platform among the technologies covered, and it adds "and more," so those five do not make up the complete list.